A sign-in connection is the record of a lasting link between an app and a user's Claude account in the Sign in with Claude beta. When one ends, Anthropic sends the app no notification. The connection's refresh token stops working at once, so the app sees an `invalid_grant` error the next time it attempts a refresh. At that point the app should treat the user as signed out.